**Questions and answers: evidence and upkeep in the grant-rfp-writer profile**

These answers describe the organization profile, the standing record of an applicant that is used by the grant-rfp-writer skill in Anthropic's Small Business plugin.

**What does the profile say about programs?**
Each program area is recorded with its outcome data. That means who is served, how many, over what period and with what results, stated as "Real numbers with real sources."

**What does it say about people?**
Key staff appear with their actual credentials, degrees, licenses and years of experience. Board composition is included where funders ask for it.

**Which input does the skill value most for new drafts?**
It ranks past applications and proposals, both won and lost, as the single most valuable input. Claude gathers them from Drive, M365 or uploads, working only from a store confirmed as the organization's and searching it by the organization's name, as the plugin's `shared/tenant-scope.md` requires.

**What gets reused from those submissions?**
Claude extracts background and history boilerplate, staff bios, program descriptions by program, and past performance write-ups by contract or grant. It also pulls out logic models, theories of change, evaluation plans, budget narratives and standard cost categories. Letters of support are kept together with who provided them.

**Which parts of the profile go out of date?**
The skill cautions that unwatched expiring fields silently disqualify a submission. SAM.gov registration needs annual renewal and commonly lapses. State charity registrations are annual in each state, and insurance certificates are annual too. Funders date-check the most recent audit. The 8(a) certification runs for a nine-year term, and HUBZone requires recertification.